Every night at midnight, a script at a car-repair estimating company copies the day's assistant conversations into a folder. Its author assumed the conversations would vanish once a mechanic closed the browser tab, and he wanted them available when a customer returned about a quote.

His assistant runs on Claude Managed Agents (beta, header `managed-agents-2026-04-01`), where each run is a session started from a saved agent configuration. Sessions are stateful resources, and their transcripts persist until you delete them. The deadline his script races against does not exist.

The same rule gives him a different chore: a transcript he no longer wants stays until he deletes it himself. Archiving the agent is a separate operation. It makes the agent read-only, cannot be undone and blocks new sessions from referencing the agent, while existing sessions continue to run.